Three or more consecutive months, the same vendor, and a similar amount within ±10%: accounts payable entries that meet these conditions count as recurring fixed costs in the cash forecast, even though they were entered as one-off bills. The resulting list is shown to the user, who is asked whether it looks right. The rule is set out for Claude in cash-flow-snapshot, one of the skills in Anthropic's Small Business plugin.